**Q: How many ways are there to run Claude on AWS, and what are they?**

Anthropic's on-demand webinar "Enterprise Transformation with Claude on AWS: Paths to Production" presents four:

1. **Claude Platform on AWS**, the full Anthropic API with AWS handling billing and sign-in.
2. **Claude on Amazon Bedrock**, where AWS serves Claude and stays the sole data processor.
3. **Claude Enterprise in AWS Marketplace**, the full Claude Enterprise product with seats and usage billed through AWS.
4. **Claude Desktop on Amazon Bedrock**, the desktop app pointed at your own Bedrock.

The webinar frames the first two as options to build on, the third as one to roll out, and the fourth as one to deploy. The recording is a rebroadcast of Anthropic's 16 September session.